An IT administrator at a logistics company is rolling Claude out to several hundred staff. She wants them to log in with their existing work accounts, and she does not want to set up each person by hand. Claude Enterprise addresses this through its identity and access controls. These cover single sign-on (SSO) and domain capture, directory sync using SCIM, just-in-time (JIT) provisioning, and role-based access control. SSO is the piece that answers her login question, while SCIM directory sync and JIT provisioning are the pieces for provisioning accounts. Role-based access control then governs what people can reach once they are in. Anthropic lists these controls among the features of Claude Enterprise, the plan it describes as built for organizations with real compliance obligations.